When the aim is to lower the chance that Claude misreads a prompt's instructions and to get more accurate output, the technique that fits is including examples in the prompt. This advice dates from July 2, 2024, when it appeared as a reference answer in the evaluation set of the Claude Cookbook's retrieval augmented generation (RAG) guide, whose recorded run used Claude 3 Haiku for generation. Reduced misinterpretation was the core point that a correct answer had to contain.